**Pendo's Novus and the Product Engineer**

Pendo is a medium-sized software company in North America. It supplies product analytics and AI tools that help companies understand how users behave and act on that understanding to drive product adoption. One of its products, Novus, detects and fixes usability issues in customer applications. Novus runs on Claude Managed Agents, Anthropic's suite of composable APIs for building and deploying cloud-hosted agents at scale.

Zain Lakhani, Pendo's Chief AI Officer, traced Novus to a change in who uses Pendo. In a customer Q&A with Anthropic he said, "Our users used to be product managers looking at dashboards. Now they're product engineers shipping code." Novus is designed for that "product engineer" persona. Most of what Pendo builds now, he said, detects what is going on inside an application and cross-references it with the codebase to suggest fixes. His example was a funnel drop-off traced to a button positioned below the fold.

The problem, as Lakhani described it, is that feedback has fallen behind shipping speed. Product managers have started coding, and developers using AI coding tools juggle several tickets at once, so a lot of code reaches production without the user acceptance testing it would once have received. Pendo does not try to slow these teams down. It watches how users respond after a release and tries to optimize within minutes.

Building this taught Pendo where its own role ends. "We learned pretty quickly that we're not a coding agent company," Lakhani said, adding that Pendo does not want to be one. It offloads the bulk of the intelligence, the coding and the reasoning to Claude as a cloud agent. Its own contribution is expertise in instrumenting product analytics, using that data well and recognizing good product usage.